**Is there a short list of reasons why Claude Platform calls an offering non-promptable?**

Claude Platform classifies an offering as promptable or non-promptable by what its end customers can do, and each typical non-promptable example carries one of four reasons:

- **Fixed output:** product descriptions written from your product data, and expense categorization that returns a category from your list.
- **Limited instructions:** a meeting recap.
- **Limited output:** a retail shopping assistant, travel search, and an airline support assistant.
- **Limited instructions and output:** a fraud check that returns "Approved" or "declined".

Each of these seven products is a typical version of its kind. If yours works differently, it can land in the other class, so look at what your own end customers are able to do.